Intelligence-sensitive use cases on Claude Opus 4.8 have a recommended floor: for most of them, the effort parameter, which trades capability against tokens spent, should be at least `high`, the level that balances token usage with intelligence. Coding and agentic work begins from a different point. For most such work the best choice, and the one to try first, is extra high effort, written `xhigh`.